A museum kiosk assistant should help visitors with the exhibit page already on screen and never open another address. Its developer is considering copying the browser driver class and deleting methods to get a restricted version.

The browser toolset in the Anthropic Python and TypeScript SDKs (beta) handles this with the `configs` option. The toolset is made of members, the individual tools such as `navigate` or `screenshot`, and `configs` takes settings per member, including whether each is enabled. List only the members you want to change.

In Python, with `MyBrowser` as your own driver subclass of `BetaAbstractBrowserToolset20260801`:

```python
browser = MyBrowser(backend, configs={"navigate": {"enabled": False}})
```

That single entry is the whole change, and no other member needs to be named. Should a `navigate` call arrive anyway, the SDK refuses it before any driver code runs.